**We're an agency billing Claude usage to clients. Most client work is in projects, but designers also open standalone chats. Which kind of tag report suits us?**

Your case calls for a Usage and Cost Analytics API report that includes chat and session tags. Those tags label work outside claude.ai projects (chats, Claude Code sessions and Cowork sessions), and they fit when you charge costs back to clients or departments and part of the work isn't in a project. They also help when you want to learn who has usage that isn't assigned to any department.

If you only ever wanted to count project tags, a report by project tag would be the choice instead. Reports with chat and session tags are in beta for eligible Claude Enterprise organizations.